The head of innovation at an insurer has one enthusiastic group ready to try Claude and is tempted to let it run the trial alone, with tasks he has picked. Anthropic's Claude adoption roadmap for financial firms advises otherwise. It recommends two or three champion teams, meaning the teams that use Claude during the pilot, rather than one.

The reason is evidence. A single team gives one data point, while two or three show whether time savings and quality gains are repeatable or came from one team's motivation and skill. Anthropic suggests picking teams with a motivated lead who is already experimenting with AI, since such leads are likely to surface the real use cases faster. It also says to let the teams surface use cases that matter to their function instead of prescribing them from above. He adds a second and third team and asks each lead to propose tasks.